**Who decides whether members can send thumbs ratings to Anthropic**

An organization using Claude on a Team or Enterprise plan may want to decide whether its people can give thumbs up or thumbs down ratings, which are submitted to Anthropic as feedback. That decision can be made by someone holding one of two roles in the organization: the Primary Owner or an Owner. Both roles can manage members' ability to submit this feedback, and the control they use is the "Rate chats" setting.